Smart Recording and Meeting Summary are AI Companion account features that Zoom MCP (Model Context Protocol) retrieval depends on. The Zoom plugin's `zoom-mcp` skill notes that semantic meeting search, meeting assets and recording-content retrieval need account features such as these to give useful results. It calls them "feature prerequisites, not scope substitutes": turning the settings on does not replace the required OAuth scopes.